# Lab exercise: a library assistant on Claude Haiku 5.5

A public library uses Claude Haiku 5.5, a model for high-volume, latency-sensitive tasks, through the Messages API. Effort (`output_config.effort`) sets how many tokens the model spends. All five levels are available, and `medium` is the default.

**Task 1: label incoming book requests by genre.** These are simple requests in large numbers, so `low`, the cheapest and fastest level, fits. Thinking is on by default and counts toward `max_tokens`. The library switches it off, which is allowed at `high` effort or below:

```python
client = anthropic.Anthropic()

response = client.messages.create(
    model="claude-haiku-5-5",
    max_tokens=1024,
    thinking={"type": "disabled"},
    messages=[{"role": "user", "content": "Give the genre: a ghost story set in a lighthouse"}],
    output_config={"effort": "low"},
)
```

**Task 2: an agent that searches several catalogues under a long prompt.** Copying the Python settings above is risky. In long agent prompts, Claude Haiku 5.5 at `low` is more likely to leave out a search, finish early or skip a check. `medium` is the start for most work, and `high` is the level for longer agent tasks, knowledge work and strict instruction following.

**Task 3: one chat that mixes quick questions with catalogue searches.** The natural design is `low` for chat turns and `high` for search turns. On supported platforms, a per-message `output_config` makes that switch and preserves the prompt cache. It works only with adaptive thinking: while `thinking` is `{"type": "disabled"}`, a per-message `output_config.effort` at another level returns a 400 error. The chat therefore omits `thinking` or sends `{"type": "adaptive"}`, relies on lower effort to reduce thinking, and leaves room for thinking in `max_tokens`.